**Our whole team has read access to a plain storage bucket. Isn't that good enough for the state file from the Anthropic Terraform provider, since it's remote?**

Being remote meets only one of the requirements. State for the `anthropics/anthropic` provider belongs in a remote backend that is encrypted, versioned, access-logged and access-controlled, and that supports locking. Read access should be limited to the pipeline that applies the configuration, so team-wide read access is too broad.

Three setups serve as examples:

- S3 with a KMS key and least-privilege IAM
- GCS with a customer-managed key
- HCP Terraform

HashiCorp's "Manage sensitive data" guide covers the rest of the topic.